**`pulse-day-record.md` and `quality-register-record.md`**

`pulse-day-record.md` is a contract in the Claude for Manufacturing plugin that the `morning-plant-pulse` skill emits. It feeds the Operations dashboard's trend, is read by the next pulse run, and belongs to chain 3. `quality-register-record.md` is emitted by two skills, `ncr-writeup` and `root-cause-capa`, in chains 2 and 5. It feeds the Quality Register dashboard, which is rebuilt on each run that writes a row. Both files define data shapes and sit in `shared/contracts/`.